"Deploying Claude across your organization: How Anthropic uses Cowork" is a guide published by Anthropic on claude.com. Anthropic describes it as a practical guide for deploying Claude Cowork across a business. It contains use cases, timelines, and lessons, and those lessons are drawn both from Anthropic itself and from other organizations. The listed reading time for the guide is 35 minutes.